**Our customer added the organization label to their Cloud KMS key and says they're done. Is one label enough for EFS?**

A second label is needed. For a customer-held key under Enterprise Frontier Safeguards (EFS) on Claude Platform, the customer follows the Google Cloud KMS customer-managed encryption key (CMEK) guide, and at the step that adds the organization label they also add `anthropic-efs-user-profile`. Its value is their user profile ID in lowercase. A customer whose ID is `uprof_011CZkZCu8hGbp5mYRQgUmz9` sets:

```
anthropic-efs-user-profile = uprof_011czkzcu8hgbp5myrqgumz9
```

After that, they send you the key's full resource name, and your company registers the key with Anthropic. The lowercase rule is specific to Google Cloud KMS; on Azure Key Vault the equivalent tag keeps its capitals.